# Questions and answers about `--approve-harness`

The Claude API skill's eval runner, `runner-scaffold.mjs`, contains a harness-integrity gate: a check that compares certain files with a recorded sha before it lets a run proceed.

**When does the flag first matter?**
Immediately. The first run of the scaffold ends with exit code 2, and that continues until someone has run it once with `--approve-harness`.

**May a coding agent add the flag to get unblocked?**
No. The human user passes it. An agent that builds the eval leaves that step to the user.

**Which files go into the sha?**
The runner itself, any lockfile that sits beside the runner or in the directory from which it is run, and the files listed in `_state.json.harness_paths`.

**Which files stay out?**
`node_modules/` is not covered. Other files are not covered either unless they appear in `harness_paths`.

**Is the sha a security control?**
It is a change detector, and only for the files that it digests. The skill's hillclimb loop runs rounds unattended by allowlisting the runner command. From that point the allowlist entry is the security boundary, and the sha is not.

**Does a runner written in Python or another language skip all this?**
It does not. A replacement for the scaffold needs its own gate, hashing the runner file plus `_state.json.harness_paths` and refusing to run on a mismatch until the user re-approves. The same replacement keeps the `--variant`, `--model` and `--reps` flags, rep-aware filenames with resume, backoff, a per-case wall-clock ceiling and a failure sidecar.